**Q: Can I send a spreadsheet or PDF to Claude straight from my computer's "Open with" menu?**

Yes, on macOS and on certain Windows installs. Claude Desktop v1.44121.1, released on 2026-09-02, added Claude to the "Open with" menu for common work files. The file types included spreadsheets, PDFs, Word and PowerPoint documents, text files, and images.

On Windows, the addition applied to Microsoft Store and MSIX installs of Claude Desktop. If Claude is missing from "Open with" on a Windows PC, look at two things: whether the app is at v1.44121.1 or later, and whether it was installed from the Microsoft Store or as an MSIX package.